A figure of 56,611 installs appeared on the claude.com marketplace page for a Claude Code plugin devoted to AI code review. That plugin connects Claude Code to an agent that reviews code on GitHub and GitLab and comments on pull requests. The listing carrying this number was the one for Greptile.